**How to start and direct a redesigned Claude project**

These steps apply to the redesigned projects that Anthropic launched in beta in Claude Code on September 17, 2026. A project has threads, which do the work, and a coordinator, which directs them.

1. **Choose a goal and a repo or context.** You select both when you start the project. Claude begins by suggesting work that it can pick up right away.
2. **Configure the project.** Five things can be set: the cloud environment, connectors, plugins, instructions and model.
3. **Supply the materials.** What a thread does depends on what it has. With repositories connected, it opens pull requests and runs your tests. With documents, it reads them and drafts.
4. **Give Claude a briefing.** Anthropic's advice is to brief it as you would a chief of staff. It routes the work to a new thread or a pre-existing one.
5. **Follow the work.** Use the main project chat to monitor and guide progress, and go into a single thread when you want to examine or steer details. Claude also checks in and follows through on work.
6. **Adjust how Claude works with you.** In a project, Claude remembers your working and communication style. You can ask it to change how often it checks in, how frequently it starts new threads, or how detailed each update is. It remembers project details too, such as the release having moved to Friday.
7. **Look in the library for materials.** The library gathers the files you add and the artifacts Claude produces, which makes relevant materials easier to find and lets new work build on past efforts.